A software tester who catalogs add-ons for his team's internal wiki needs to record exactly which functions a tax-estimating add-on exposes to Claude, with names spelled correctly.

For Aiwyn Tax (formerly Column Tax), a plugin in the Claude marketplace that estimates federal and state taxes with Aiwyn's tax engine, the listing names nine tools:

- `check_tax`
- `calculate_tax`
- `tax_years`
- `tax_jurisdictions`
- `tax_namespace_schema`
- `tax_namespaces`
- `tax_simple_return`
- `generate_tax_pdf_tool`
- `generate_uuid_v5`

Five of the names begin with `tax_`, two begin with `generate_`, and the remaining two are `check_tax` and `calculate_tax`. The tester should take care with the similar pair `tax_namespace_schema` and `tax_namespaces`, which are separate entries. His wiki note can add how Aiwyn Tax is used: a person gives Claude tax documents, such as W-2s, and gets a 1040 PDF back.